**Q: Client sends my MCP server a garbage cursor on `prompts/list`. What error code?**

Use -32602 (Invalid params). In the Model Context Protocol (MCP), an invalid pagination cursor SHOULD result in an error with that code. The cursor is the opaque string token that a client passes in `params.cursor` to continue a list from a given position. Servers SHOULD handle invalid cursors gracefully, and -32602 is the recommended code for reporting them. The same guidance applies to the other paginated operations, which are `resources/list`, `resources/templates/list` and `tools/list`.